Somewhere between 30 and 120 days is how long a Zoom cloud recording lasts before it is deleted automatically, with the actual figure set by the Zoom account's settings. An integration that wants to keep a recording longer therefore needs to download it and archive a copy before that expiration. This 30-120 day range and the advice to archive early come from the Recording & Transcription guide in the partner-built Zoom plugin for Claude, published in anthropics/knowledge-work-plugins.